**I heard bedrock-runtime has Resumable Messages now, so I assume any call style and any region is fine. True?**

Two limits apply. On Amazon Bedrock (bedrock-runtime), Resumable Messages works through InvokeModel only, and Converse doesn't support it. AWS GovCloud is excluded, both for bedrock-runtime and for Amazon Bedrock. On both, the feature is in beta.

If you're comparing platforms, Resumable Messages is also in beta on these:

- Claude API
- Claude Platform on AWS
- Claude Models on Google Cloud (Anthropic managed)
- Claude Models on Google Cloud (Google managed)
- Microsoft Foundry

The beta header for the feature is `resumption-2026-10-08`.